A solo game developer wants Claude to write quest dialogue in her studio's style. She drafts the instructions alone, then tries them in the same conversation where she already explained everything, so missing details stay hidden.

Her instructions belong in an Agent Skill, a `SKILL.md` file that Claude loads when relevant, and the most effective way to develop one splits the work between Claude instances. One instance, called Claude A, helps design and refine the instructions. Claude B, a fresh instance with the Skill loaded, tests them on real tasks.

The arrangement works because Claude models can both write effective agent instructions and identify what information agents need. She builds the dialogue Skill with Claude A, gives Claude B real quests to write, and carries her observations back to Claude A.